A 40% drop in spending to feed the same neighbors is the result one nonprofit reported for a partner agency. The agency had been shown a comparison between its retail costs and the cost of purchasing through the nonprofit. The nonprofit said it made that comparison using Claude, in a testimonial that appears on Anthropic's Claude for Nonprofits page.